Whether a Google Tag Manager container sets its consent defaults on Consent Initialization, ahead of any tag, is one thing a Consent Mode v2 check can examine. Another is the full set of four consent types, ad_storage, analytics_storage and ad_user_data among them. PaidSync's Claude marketplace plugin, Google Tag Manager Skills by PaidSync.ai, handles both through its gtm-consent-mode-check skill.